**First time using `AnthropicVertex` in Python. What's the minimal setup for the US multi-region endpoint, and what changes for the EU one?**

Install the package with `pip install -U "anthropic[vertex]"`, then pass `"us"` as the region when you build the client for Claude Models on Google Cloud (Google managed):

```python
from anthropic import AnthropicVertex

client = AnthropicVertex(project_id="MY_PROJECT_ID", region="us")
```

Requests from this client can go to any region in the United States. For the European Union multi-region endpoint, change one argument to `region="eu"`. The client authenticates with Application Default Credentials, so you might need to run `gcloud auth application-default login` first. On Claude 4.5 and later models, either multi-region endpoint costs 10 percent more than the global one.